**Error after enabling citations on tool results only**

*I thought the citations switch was per result, since it sits on each block. I turned it on for what my search tool returns and left the pre-fetched background results alone. Now the Claude Messages API request errors. Why?*

Although the `citations` field is written on each `search_result` block, the setting is all-or-nothing for a request: every search result has citations enabled, or every one has them disabled. A mixture causes an error, and that includes a mixture of results in user messages and results in tool results.

Citations are disabled by default, so the background results you left alone are off while the tool's results are on. Add `citations={"enabled": True}` (Python SDK) or `"citations": {"enabled": true}` (JSON) to every block, wherever in the conversation it appears.